Thirty days is the longest lookback for retrieving Claude Cowork sessions that ran on members' computers in an organization with HIPAA enabled, and a retention period shorter than 30 days narrows the window to that period. Anthropic captures these local sessions so the organization can retrieve them, provided it has both enabled HIPAA and turned on the Compliance API, which is the interface that returns them. The behavior applies where members still see Chat and Cowork as separate options.